**Design note: sharing Agent SDK sessions across autoscaled workers**

**Context.** Our agent runs on the Claude Agent SDK in autoscaled worker containers. A follow-up request for a session may land on any worker.

**Problem.** The SDK's default is to write session transcripts to JSONL files under `~/.claude/projects/` on the local filesystem. Autoscaled workers do not share a filesystem, a limit that serverless functions and CI runners have as well, so one worker cannot see a transcript that another wrote. The containers are also ephemeral.

**Decision.** Attach a `SessionStore` adapter, which mirrors transcripts to a backend of our choice. An object store, a key-value store, or a database all qualify. A shared store lets replicas resume each other's sessions, and an external one survives restarts and redeploys. A third common motive for a store is compliance and audit, where transcripts stay in storage the owner already governs with its own retention rules, encryption, and access controls.

**Addressing.** The SDK identifies each transcript with a `SessionKey`, and the backend's key scheme includes all of its fields:

- `projectKey` (`project_key` in Python) is a stable, filesystem-safe encoding of the working directory.
- `sessionId` (`session_id` in Python) is the session UUID.
- `subpath` is optional and is set for a subagent transcript or sidecar file rather than the main conversation.

**Constraint.** A shared backend is not sufficient alone. Since the working directory is encoded in `projectKey`, a worker that resumes or continues a session from the store has to run from a working directory matching the original run's. Every worker image therefore starts the agent from the same directory.